Eight HTTP status codes (200, 201, 400, 401, 403, 404, 409, 500) are named as appropriate in one example prompt for a user-management API. The prompt wants message detail to depend on the environment, with detailed errors for development and generic ones for production. It further asks that validation failures produce field-specific messages and that one error format hold across all endpoints. These are the error handling requirements of the sample Claude Code REST API prompt in Anthropic's guide "Scaling agentic coding across your organization".